A data platform lead wants every department to be able to ask an AI agent questions about the company warehouse. Her concern is that each team should see only its own slice, and she does not want her group to write and maintain that permission layer.

Carvana faced this with its homegrown Slack bots, and its account of Claude Tag addresses it. Claude Tag can run under its own scoped identities, so Carvana set up one connection to its cloud data warehouse plus separate identities that give individual teams their own slice. Alex Devkar, SVP of Engineering and Analytics at Carvana, put it this way: "Claude Tag gives us the flexibility to provide teams with access to the data they need while maintaining appropriate controls. Previously, we would have had to build and maintain those protections ourselves."